The activity feed in a concert-ticketing admin panel should label each thing an agent does: talking, running a tool, waiting, failing, finishing. Its Java developer has been searching each event's printed form for keywords to guess the label.

Events streamed from a Claude Managed Agents session already say what they are. The Anthropic Java SDK gives each event `is...()` checks for its kind and `as...()` accessors that return the typed contents:

- `isAgentMessage()` pairs with `asAgentMessage()` for the agent's message.
- `isAgentToolUse()` pairs with `asAgentToolUse()` for a tool call.
- `isAgentMcpToolUse()` pairs with `asAgentMcpToolUse()` for an MCP tool call.
- `isSessionStatusIdle()` pairs with `asSessionStatusIdle()`, which exposes the stop reason.
- `isSessionError()` and `isSessionStatusTerminated()` flag an error and the session's termination.

Test first, then read:

```java
if (event.isAgentToolUse()) {
    System.out.println("[Using tool: " + event.asAgentToolUse().name() + "]");
}
```